**Telling whether a token was meant for this MCP server**

Tokens issued for anything else must be turned away by a Model Context Protocol (MCP) server, so each token needs to show its intended recipient. An MCP client supplies that recipient as the `resource` parameter, for example `https://your-server.com/mcp`, and the authorization server should carry the value into the token. Check how the product does it, because a setting may be required, or the value may be configured on a scope instead. The field that ends up holding it is the audience, the `aud` claim of a JWT.